**New to Cowork here. What does the Sales plugin actually give me?**

The Sales plugin for Claude Cowork covers prospecting, crafting outreach, and building deal strategy. It also helps you prepare for calls, manage your pipeline, and write personalized messaging that moves deals forward. It comes with skills, which you call with a slash command, including `/pipeline-review` and other account-health skills. Those skills are already structured to score a book of business and flag what is at risk, so they make a good starting point for work such as a renewal risk audit. If your admin manages plugins, the plugin may not be available to you yet.